Tomás, who maintains a gateway for a university library, pasted a single public key into his verifier's configuration months ago. He wants a sturdier way to confirm that the tokens Claude presents are properly signed.

Claude Tag's federated agent access publishes its signing keys as a JSON Web Key Set (JWKS). The gateway should fetch them from the JWKS named in this discovery document:

```
https://identity.anthropic.com/agents/.well-known/openid-configuration
```

Three rules apply to the signature check. The gateway accepts the ES256 algorithm only. It picks the key that matches the token's `kid`, the key ID. When a token arrives with a `kid` that the gateway doesn't recognize, it refetches the JWKS before rejecting the token. Tomás replaces his pasted key with this lookup and refetch step.